**Q: Every request we send repeats a long system prompt and the same tool definitions. Can I cut that overhead on Claude Platform on AWS?**

Yes, use prompt caching. On Claude Platform on AWS it can cache tools, system prompts and message history, which reduces both latency and cost. Your repeated tool definitions and system prompt are both cacheable, and so are the earlier turns of a conversation.

All prompt caching capabilities are available on this platform:

- the 5-minute TTL (time to live, meaning how long a cached entry lasts)
- the 1-hour TTL
- automatic caching

None of the three is held back compared with the first-party Claude API, so a caching setup built there has the same options on AWS.